# Troubleshooting: null fields in a Get Skill Usage response

**Applies to:** the Claude API's beta endpoint `GET /v1/organizations/analytics/skills`, for Claude Enterprise organizations with a `read:analytics` API key.

**Symptom:** a skill row returns null where a value was expected. The cause depends on the field.

**`estimated_overage_spend` and `attributed_list_price` are both null.** Spend reporting may not be enabled for the organization. The other shared cause is an `office_agent` product cut dated before 2026-06-18, the Office Agent attribution data-start. Null differs from "0". For `estimated_overage_spend`, "0" says that no overage spend was attributed. For `attributed_list_price`, it says that attributable usage existed but none was attributed to this skill.

**Only `attributed_list_price` is null.** Check the product. This list-price value is built from request-level attribution in Claude Code, Cowork and Office Agent, and claude.ai chat adds nothing to it. A `chat` product row is therefore null, and an ungrouped row, which covers those three products alone, is null if no attributable usage exists.

**`enable_count` is null.** This claude.ai-only field is an org-wide count of distinct accounts that enabled the skill on one day, analogous to plugin `install_count`. Remove any `group_by[]` or `filter[]` on `user_id`, `rbac_group_id` or `product`, and send `date` in place of `starting_date`/`ending_date`, since summing days would double-count members. It also stays null when enable reporting is not enabled for the organization.

**`share_status` is null.** The values `private`, `organization` and `public` exist for claude.ai only. Skills used solely in Claude Code or Office have none, and share-status reporting may not yet be available for the organization. The field is filterable with `filter[]=share_status:{value}`.

**`plugin_id` is null.** The field holds the originating plugin's ID as the Plugins API returns it. Anthropic's plugins give null, as do cases where the plugin isn't known.